**In the Clinical Trial Forecast skill, I assume the step that condenses a trial can fill holes from Claude's general knowledge and tidy up the citation style. Correct?**

No on both counts. The `trial_checklist_condense` prompt in the anthropics/life-sciences repository limits Claude to the trial's item files under `analyses/{{nct}}/items/` and its registry summary in `trials/{{nct}}.json`. The instruction reads: "Do not invent facts beyond those files; keep citations exactly as written there."

A fact absent from those files is therefore not to be supplied, and a citation is to be carried into the analysis document and trial card in its original form. The prompt also gives missing information its own place: the analysis document has a "Gaps and paper requests" heading, and a `gaps` list is returned as well.